A recipe-planning app on Claude Opus 5.5 starts getting 400 errors. Its helper function marks whatever message comes last for caching, and the last message is now a one-turn reminder.

The reminder is a `role: "system"` message with `clear_at: "next_user_message"`, a Claude API feature under the beta `mid-conversation-system-clear-at-2026-08-21`, offered on the same models and platforms as mid-conversation system messages. It renders for one turn and is not cache-eligible, so `cache_control` on it is rejected with a 400.

The cache breakpoint, which is the `cache_control` marker ending the prefix to cache, belongs on the user turn just before the reminder:

```json
"messages": [
  {"role": "user", "content": [
    {"type": "text", "text": "Plan three dinners.", "cache_control": {"type": "ephemeral"}}
  ]},
  {"role": "system", "content": "Keep each recipe under 30 minutes.", "clear_at": "next_user_message"}
]
```

The helper should skip the reminder and mark that preceding user turn.